**What a request hook's block or answer withholds**

A request hook, installed on the machine of a Claude Tag self-hosted Agent Proxy (public beta), sees a session's requests before the proxy describes them to Anthropic. It can block a request or answer it itself, and such a request isn't sent to Anthropic. Two things remain exposed. Whatever the hook returns goes to the session and can appear in the session's transcript, which reaches Anthropic. What Claude writes in the session, such as the command that made the request, still reaches Anthropic too.